**Order of steps when sampling real traffic for a Claude eval**

A developer who plans to build eval inputs from a Claude application's production traffic has a step to complete before fetching anything. Retention of the data and the personally identifiable information (PII) it may hold both need answers first; pulling the data and committing the input file come afterward. Reversing that order, or never asking at all, is the eval-building failure mode called ignoring data handling.